**Briefing: the Sent plugin in the Claude marketplace**

Sent is a plugin listed in the Claude marketplace at claude.com/marketplace/plugins/sent. Its listing states its purpose as follows: "Send and manage SMS, WhatsApp, and RCS messages with Sent." The plugin therefore covers three messaging channels. SMS stands for Short Message Service, the standard text message. WhatsApp is a messaging app. RCS stands for Rich Communication Services.

The listing names six further tasks, and they can be read as two groups of three.

The first group concerns getting ready to send. According to the listing, the Sent plugin can be used to register US A2P 10DLC brands and campaigns. A2P means application-to-person messaging, 10DLC means 10-digit long code, and the registration that the listing describes is for the US. The same group includes authoring WhatsApp templates and launching RCS agents.

Integration, analysis and migration make up the second group. The listing says that the plugin can build webhooks, which are HTTP callbacks that one system uses to notify another of an event. It can also analyze deliverability, meaning how well messages reach their recipients. Finally, the listing says that the plugin can be used to migrate to Sent from other messaging providers.

All of these capabilities are claims made in the plugin's marketplace listing.